**Q: Checking my understanding: the missing-prompts failure in the long-horizon coding agent demo only shows up with a separate target repo, because the original repo carries its own prompts. Correct?**

A: That matches what LEARNINGS.md in the archived repository anthropics/riv2025-long-horizon-coding-agent-demo reports. The original harness repo has `prompts/` committed, so cloning it gives the `claude_code.py` subprocess everything it needs. A separate target repo is the intended deployment pattern, and a thin one that contains only `.github/` workflows typically has no `prompts/` committed. In that setup the prompts are baked into the Docker image at `/app/prompts/`, while the subprocess's working directory points at the cloned repo, which lacks them. The prompts exist in the container, but with `PROJECT_ROOT` unset the script looked in the clone instead.